`limits.stream_idle_timeout` (`CMA_LIMITS__STREAM_IDLE_TIMEOUT`) acts on a single attempt of a model call on a self-hosted Claude Managed Agents server. If the response delivers nothing for that long, `5m` by default, the server gives up that attempt. A second setting, `limits.model_call_timeout` (`CMA_LIMITS__MODEL_CALL_TIMEOUT`), acts on the call as a whole. It defaults to `20m`, includes retries, and causes the server to cancel the call when the time runs out.